A math interventionist has seen handouts for struggling students so crowded with hints that the children could not tell which hint went with which question. He asks how much help should sit next to each problem, and where.

Anthropic's `k12-lesson-differentiation` skill sets a limit in its math worksheet outline. Each problem N may have at most one scaffold block, meaning a piece of support tied to that problem. The block is placed directly above the problem and is headed "For Problem N — ...", so the link between hint and question is printed on the page.

Two further conditions apply. These scaffold blocks are used on the Below tier only, the worksheet for Group A. They also follow the fade set out in rules R4 and R7 of the skill's eight differentiation rules. The problem text beneath the scaffold stays identical on all three tiers.